**Monthly spend limit** is the Claude Console setting that restricts spend for an entire organization on Claude Models on Google Cloud (Anthropic managed). Until someone sets it, the field displays the usage tier's cap, or **No limit set** when the tier has no cap. For narrower control, a limit can be placed on a single workspace. Every workspace accepts one except the Default Workspace.